**The old bucket after a switch**

The old bucket in an Enterprise Frontier Safeguards (EFS) storage move can go on receiving new Sealed Safety Data for a while after a workspace is switched, because the move doesn't take effect right away. EFS is a beta feature of Claude Platform. This overlap can continue even after objects have started arriving in the new Amazon S3 bucket. Two things therefore have to stay: the old bucket itself, and Anthropic's access to it. Removing either one early can lose new data.